Tide tables, berth fees and fuel-dock hours for a sailing app are scattered over dozens of marina websites. Some show the figures only after a date is picked or a tab is opened, and the app's hand-written scraper needs separate rules for each site.

Since the whole task happens on webpages, the browser use tool is the one to choose. Through it, Claude navigates to a page, reads what is there, and interacts with it, which covers the sites that need input first.

The tool can be run through the browser toolset class, which is in beta and available in Anthropic's Python SDK and TypeScript SDK. The developer supplies a browser and a driver (the code that operates the browser), then passes the driver instance in the tool runner's `tools` list. The SDK forwards Claude's calls to the driver and builds each `tool_result`.